Claude Campus Ambassadors, Anthropic's program for student-led AI initiatives, spans a full school year, running from September 2026 to June 2027. Its application window opened on September 1 and closed on September 12, and Anthropic said it would review applications on a rolling basis. The program is closed for Fall 2026.